A "success" recorded for an OAuth app in the Claude Compliance API activity feed should not be read as proof that credentials were issued. On a `platform_federated_authentication` activity for such an app, the word confirms only that the app authenticated. The value comes from the field that reports whether a token exchange went through or was denied, namely `outcome`, inside the activity's optional `status` object (`status.outcome`).